**What should I log to catch a harness that rewrites old turns?**

*Third-party agent framework, Claude Fable 5.1. Need evidence it edits history. Which field?*

Log `input_transformations`. Run a session against the Claude API with `prefix_mismatch_behavior` set to `"drop_block"`, and record that field as the session goes. In this mode the API drops thinking blocks that fail the prefix check, the test that everything before a block (system prompt, tool list, earlier messages) is unchanged. The log helps you find the edits the framework makes.

Two details matter for setup. The setting is nested under `thinking.block_binding`, and it works only when the request carries the beta header `thinking-binding-controls-2026-08-01`.

```json
{"thinking": {"block_binding": {"prefix_mismatch_behavior": "drop_block"}}}
```